# Decision guide: choosing a Lovable MCP Server tool by name

The Lovable MCP Server is the Lovable connector in the Claude marketplace, used to create, iterate on, inspect and deploy Lovable projects. This guide matches common questions to the ten-plus tools that handle messages, inspection, knowledge and visibility. Each match follows from the tool's name.

**Is the task about a message?** Two tools apply. Sending is covered by `send_message` and retrieving by `get_message`.

**Does the task concern files?** The names to know are `list_files` and `read_file`. The second is the only listed tool whose name starts with `read_`.

**Are changes the subject?** A diff comes under `get_diff`, and edits come under `list_edits`. With the two file tools, these make up the server's four inspection tools.

**Is knowledge involved?** Two choices settle the tool: the level, and whether the task gets or sets.

- Workspace level, getting: `get_workspace_knowledge`
- Workspace level, setting: `set_workspace_knowledge`
- Project level, getting: `get_project_knowledge`
- Project level, setting: `set_project_knowledge`

**Should visibility change?** The choice depends on the target. A project calls for `set_project_visibility`, and a folder calls for `set_folder_visibility`.

The prefix `set_` narrows the search quickly. Four listed tools begin with it, and all four appear above: two for knowledge, at workspace and project level, and two for visibility, at project and folder level.